`workflow_run_phase_id` works as a lookup key into a run's `phases` list in Claude Managed Agents (beta). It arrives on `workflow_run.phase_started`, an event of a dynamic workflow run, and today it always equals the `id` of one of the phases sent on `workflow_run.created`. The API does not promise that this stays true, so the lookup needs the ID as its fallback. In Python, with `phases` held as a list of dicts:

```python
names = {p["id"]: p["name"] for p in phases}
label = names.get(workflow_run_phase_id, workflow_run_phase_id)
```